A patient advocate reading a draft trial protocol has three questions on behalf of volunteers: who might get their tissue later, whether anyone could make money from it, and whether they would hear about findings.

The draft came from the clinical-trial-protocol skill in Anthropic's anthropics/healthcare repository, whose guidance for protocol Section 10.4 addresses all three. Blood, tissue and other biospecimens may be stored for future research, and they are coded or deidentified. The research is unspecified at the time of the study and may include genetic or genomic research, biomarker discovery or other exploratory work. Specimens may be shared with other researchers, academic or commercial. Commercial use is possible, and the participant receives no financial benefit from it. Results of future research are not returned to participants unless they are clinically actionable and the institutional review board (IRB) has approved their return.